**The docstring of the Claude Cookbook `zoom` tool**

The docstring of `zoom`, the Python image tool in the Claude Cookbook, says when the tool applies and what it returns. The Anthropic Python SDK's `@beta_tool` decorator builds the tool's schema from this text together with the function signature. It presents `zoom` as the tool for details too small to read confidently in the full view:

```python
"""Zoom into a rectangular region of an image to see it magnified.

Use this whenever text, numbers, lines, or details are too small to read
confidently in the full view. The region is cropped from the image's
full-resolution original and scaled up to fill the image budget, so
small elements become much easier to read. Coordinates are absolute
pixels in the image as you see it, origin at the top-left corner.
Zoom again on the result for even finer detail.
"""
```

The `Args:` part is omitted here.